**What do I need to give Claude before asking it for on-brand materials?**

*First time trying this. What's the minimum setup?*

Two things. First, tell Claude which materials you need, such as a business card and a matching flyer. Second, upload your brand or style guidelines, for example a style guide saved as a PDF. The guidelines are the required context: they are how Claude matches your exact visual identity, including typography, colors, spacing and overall aesthetic. In your message, point to the upload directly with something like "Match my branding guidelines document I've uploaded. Follow the typography, colors, and spacing exactly."